**My call to create a workspace through the Claude API failed with a 400. Where in the response do I find the specific reason?**

Check `error.details.error_code` in the response body. The Create Workspace endpoint, `POST /v1/organizations/workspaces`, is part of the Claude API's beta organization endpoints, and it puts its endpoint-specific code in that field. Values include `approval_required`, `storage_verification_failed` and `user_profile_not_found`. Since most of these codes share HTTP status 400, the status alone won't tell them apart, so branch on the code instead.

Your handler should also expect failures outside this endpoint's own list. Like every method in the Claude API, Create Workspace can return the general HTTP errors too.